Extra words about cost can lower how many subagents an agent starts. Anthropic compared a short and a long version of a subagent tool description on Claude Fable 5.2 at `high` effort, and the long one, which focused on what a subagent costs, produced about half as many subagents. A developer facing too much delegation can expand the cost explanation in their own subagent tool description and then test whether the change helps.